403 Forbidden from the Claude Compliance API normally signals a missing scope, with two exceptions. A flagged message read on the Safety Cases API can return a 403 with other causes and other messages. A project or file delete on a project in the new projects experience can also return a 403 unrelated to scope. That second case is a delete refused by organization settings, and it usually carries an error code.